# Design note: a ticket-triage agent on Claude Managed Agents

**Goal.** An agent relabels and reassigns tickets in Linear and looks up order status through a separate REST API. Anthropic hosts the agent loop, and each run is a session.

**Environment.** The team already has an environment, meaning a sandbox config, built for another agent. Claude Managed Agents shares environments across agents, so the design reuses it and creates nothing new.

**Linear access.** The agent declares the Linear MCP server, and its credential goes into a vault, the platform's credential store. MCP credentials are matched to their server by URL and auto-refresh, so the application carries no refresh logic for them. Vault credentials are also write-only, which rules out any plan to read the token back from the vault later.

**Order API key.** The key is stored as an `environment_variable` credential. Scripts in the sandbox handle only a placeholder, and the real value is swapped in at egress, as the request goes out.

**On-demand runs.** When a support lead asks for a triage pass, the session is kicked off with `user.message`. The run changes records in an outside system and produces no artifact, which is one of the cases that event is meant for. The same event fits if the lead keeps a conversation going or sends a series of requests.

**Nightly runs.** A scheduled pass does not use per-session kickoff. The team creates a deployment with `deployments.create()`, supplying `schedule` and `initial_events`. Each firing creates its own session autonomously, so no application code has to start the nightly run.